**Standards Track SEP: promotion of an MCP extension to Core**

A Standards Track SEP is the proposal that promotes a Model Context Protocol extension into the core protocol under SEP-3392 (created 2026-09-25). It is reviewed like any other Standards Track SEP and MAY come from an extension at either the Beta or the Stable stage. The SEP MUST cite the extension's repository and location. Core behavior MAY differ from what the extension did, but the SEP MUST define those differences so that each protocol revision has one defined behavior.